Job-post-builder, in Anthropic's Small Business plugin, supplies one example merge question per phase, each showing how Claude might flag gaps in a document the user already has. The Phase 3 example concerns a job post with no opening hook or description of what success looks like in year one. In Phase 4, the interview guide lacks an interview stage map or a debrief guide. The Phase 5 example points to an offer letter without an at-will employment clause or a legal review disclaimer.